Launch is set for Thursday, and Amara, a project coordinator, has heard that the privacy policy has a gap related to the new feature. She needs to know whether the policy change comes first.

The Timing section answers that in the direct query output of the policy-monitor skill, part of the privacy-legal plugin in the GitHub repository anthropics/claude-for-legal. Direct query mode checks a proposed practice against the current policy. If any gap is REQUIRED, the line reads "Policy update should happen before this goes live." If the gaps are ADVISABLE, it reads "Can proceed; update at next policy refresh."

REQUIRED marks a gap where not updating creates a material misrepresentation; ADVISABLE marks a policy that is silent but not in conflict. One REQUIRED gap is enough to trigger the first line. Amara takes the result to counsel, since every output is a draft for attorney review.